# Briefing for engineering managers: Anthropic's claims about agentic coding and teams

**Subject.** Agentic coding means using AI agents, such as Claude Code, that execute entire development tasks autonomously. The points below are claims Anthropic makes in its article "What are the key benefits of transitioning to agentic coding for software development?"

**Staffing across the stack.** Anthropic argues that it becomes significantly easier to contribute to any layer of a system. Database query optimization is open to frontend developers, UI performance work is open to backend specialists, and infrastructure automation is open to junior developers.

**Hiring.** The article says hiring strategies change as a result. An organization no longer has to search for rare combinations of expertise. It can hire people with strong fundamentals and let agents bridge the specialized knowledge gaps, taking on diverse projects without a specialist developer for every technology stack.

**Quality.** Agents are described as quality gatekeepers, which keep standards consistent regardless of deadline pressure or an individual developer's experience level. Anthropic says teams that implement agentic coding will see four results:

- fewer production incidents
- reduced accumulation of technical debt
- faster debugging when issues occur
- more maintainable codebases

**Rollout.** Adoption does not have to happen all at once. The article's FAQ states that Claude Code integrates with existing development workflows through terminal integration and can be incorporated into current practices gradually. It suggests starting with specific tasks like testing or documentation, then expanding to complete feature development.